**To give dynamic workflows more parallelism I raised `limits.max_live_subagent_threads` from 25 to 500 on our self-hosted Claude Managed Agents server. No change. Wrong setting?**

Yes. That setting governs subagent threads, and the agents of a workflow run don't count toward it. They count toward `workflows.max_live_threads`, which caps the agents that all of a session's runs can have at once and defaults to `128`. A single run is further held to `workflows.max_live_threads_per_run`, `64` by default.

If you use `store.backend: postgres`, one more number matters. Workflow agents have a separate limit of the same size as `scheduler.max_concurrent_turns`, the setting for the most turns that one server runs at once (default `128`). You can put the subagent setting back to `25` unless ordinary subagents need the room.